# Briefing: Scopes for Zoom Bots and Backend Automation

**Subject.** This briefing covers guidance from the OAuth scopes reference in the Zoom plugin, a partner-built Claude plugin for Zoom integrations in the anthropics/knowledge-work-plugins repository. A scope is a permission requested during OAuth authorization, and the `:admin` suffix extends it from the current user to all users in the account.

**Recommended type.** Two use cases point to Server-to-Server OAuth in the reference: a bot that creates meetings for users, and backend automation that runs with no user login. Both are paired with the example scope `meeting:write:admin`.

**Meeting scopes.** Viewing meeting details is covered by `meeting:read`. Creating, updating and deleting meetings is covered by `meeting:write`, and `meeting:master` provides full meeting access. The admin forms are `meeting:read:admin`, `meeting:write:admin` and `meeting:master:admin`.

**Recording scopes.** Recordings are listed as a separate resource. An app views and downloads recordings with `recording:read`, deletes them with `recording:write`, and has full recording access with `recording:master`. Across the account, the equivalents are `recording:read:admin`, `recording:write:admin` and `recording:master:admin`.

**Practices.** The reference names three. The first is to request only the minimum scopes that the app needs. Under that rule, a backend job that only downloads recordings would ask for `recording:read:admin` and leave out `recording:write:admin`, whose listed action is deletion. The second is to tell users why each scope is needed. The third is to fall back gracefully when a scope is denied.